**Q: Do I need to paste my identity provider's signing keys into the Terraform config for a Claude API federation issuer?**

Avoid doing that. An issuer in Workload Identity Federation can locate its signing keys through OIDC discovery, and that is the approach to take. The issuer's `jwks` attribute does accept inline keys, but those rotate only when you edit the configuration. In the Anthropic Terraform provider, an issuer for GitHub Actions that relies on discovery needs just a name and a URL:

```hcl
resource "anthropic_federation_issuer" "github" {
  name       = "github-actions"
  issuer_url = "https://token.actions.githubusercontent.com"
}
```

If your organization already has a GitHub Actions issuer, import it into Terraform and set `name` to its existing name instead of creating another.